**Q: We call Claude through Google Vertex with the Python SDK. Token counting for messages showed up in 0.38.0, so that version covers us, right?**

Not for Vertex. The Anthropic Python SDK did add message token counting in version 0.38.0 on 2024-11-01, but token counting for the Vertex client was a separate, later addition. It came in version 0.41.0, released on 2024-12-17, about six weeks afterward. For a project that counts tokens through the Vertex client, treat 0.41.0 as the minimum version. The 0.38.0 date marks when message token counting first entered the SDK, in the same release that brought PDF support.